**What is the Jotform thing in the Claude marketplace?**

Jotform is listed in the Claude marketplace as a plugin, which its listing also calls a connector. It is for creating forms, surveys and quizzes and for analyzing the submissions that come back. Once you add it to Claude, you can create a form, edit it and analyze the responses directly inside Claude, so you do not have to leave the conversation to do that work. The listing names surveys, research questionnaires, client intake forms and internal request workflows as typical cases, and says you handle them using natural language.